Intent makes no difference when a Model Context Protocol server contains malware: whatever the purpose behind it, the server qualifies for removal. That rule belongs to the moderation policy of the official MCP Registry at `registry.modelcontextprotocol.io`, currently in preview. The policy handles security vulnerabilities differently, leaving vulnerable servers listed. Active moderation of the MCP Registry is limited, so a listing is no guarantee that a server is free of malware.